Salesforce, Google Drive and Zendesk are the three suggested connectors for account tracking in Claude Cowork, the workflow that rates a customer account red, yellow or green. Zendesk is added as a custom connector. Once it is connected, Cowork can read open and recently solved tickets, so the health call reflects what the support team is actually seeing on the account.